`compartment_id` is the field in which the Get Workspace endpoint returns a workspace's compartment ID. The sample AWS KMS key policy for customer-managed encryption keys (CMEK) on Claude Platform on AWS requires that value. The Claude Console shows it too: open the Data retention page, select the workspace from the dropdown menu at the top, and copy **Compartment ID** under **Encryption key**.